**Steering how Claude Opus 5 talks during a task**

Claude Opus 5 tends to announce what it is about to do in agentic sessions, and its messages there are often longer than those of prior models. Explicit guidance on communicating with the user helps. Describing the desired updates works in either direction, for more narration or less, and for a change of style. Positive examples of the wanted style tend to be more effective than instructions about what not to do.